Who looks at Safety Cases after a workspace on Claude Platform on AWS adopts the Enterprise Frontier Safeguards beta? People at your organization do. Once the saved change has taken effect, new prompts and responses from that workspace are no longer seen for review by Anthropic's small, specialized team. That team's work is called Anthropic Human Review. The Claude Console switches it off at the moment you save EFS for the workspace, and it's never on alongside EFS.